How many opportunities were won or created, and for what amount, by month, type or stage? For Salesforce data mapped into Common Room, that kind of question has an exact answer. A narrower question, namely which accounts opened opportunities given one rep's actions, one segment's actions or one month of actions, yields attribution at the account level. The Common Room plugin's roi-attribution skill labels that second route Path A.